Servers in a brand-new data center are about to host the link between Claude and a brewery chain's batch-tracking tool. The older link ran from anywhere without trouble, so the infrastructure engineer didn't plan any network paperwork, even though the company restricts its Claude Enterprise organization to listed addresses.

The two cases behave differently. The organization's IP allowlist, the list of addresses it permits, doesn't limit where a research preview MCP tunnel's token works, which is why the old install never needed an entry. The allowlist does apply to connect tokens, the credentials listed in a tunnel's **Connect tokens** section. Any tunnel install that uses a connect token therefore needs an allowlist entry. The engineer adds the entry for the new servers as part of the checks before migrating away from the research preview.